**The `created_by_me` query parameter**

`created_by_me` is an optional boolean query parameter on List Memory Stores (Amazon Bedrock), the beta Claude API endpoint for listing memory stores. When it is true, the results contain only the memory stores that the caller created. Its default is false, so a request that omits it is not restricted by who created each store.

```
GET /anthropic/v1/memory_stores?created_by_me=true
```